Adding a tiny margin to the previous cap may fail to revive a paused Claude Managed Agents session, because consumption at the pause is usually a fraction beyond that cap. Any replacement cap for a session budget, whether raised or lowered, has to be strictly greater than the consumed list cost. Otherwise the API returns 400 with `budget.max_list_cost must be greater than the session's consumed list cost`. The right starting figure is not the old `max_list_cost` but the session's reported `usage.list_cost`.